Taking a return through approval, receiving, and resolution in a chat with Claude is something the user confirms. The tools available for returns are `approve_return`, `reject_return`, `receive_return_items`, `resolve_return`, and `add_return_comment`, alongside `list_returns`, `get_return`, `list_return_workflow`, and `get_return_workflow`. They belong to AfterShip Post-Purchase, a plugin in the Claude marketplace that works with a user's connected AfterShip data.